A startup founder choosing a model provider wants to hear what another fast-moving company said about the help it received during a launch. Harvey, the legal AI company that integrated Claude into its platform in under a month, commented on this in Anthropic's case study. Niko Grupen, Harvey's Head of Applied AI, said: "Working with the Anthropic team has been a real delight. We've had support from day one—from leadership all the way to the implementation team." He tied the point to Harvey's pace: "We're a company that moves at the speed of light, and having a partner that's in the trenches with us goes a long way." The founder can take this as one customer's account of its own Claude deployment.